**Q: If one of our agents misbehaves and we use Workload Authorization Grant, we can shut off just that one without breaking the others, right?**

Yes, that is one of the benefits Anthropic describes. Workload Authorization Grant (WAG), an open standard built on OAuth, has no shared keys: every agent holds its own short-lived credential, so access can easily be revoked without affecting other deployments. The same design brings two further advantages. Each agent can be traced across the systems it uses, and because access is scoped to the agent's permissions, you can give it only the access it requires. With a shared key, by contrast, cutting off one agent means replacing the key for all of them.